**`IsUserConfigMaxRoomUserLimitsEnabled` and `nUserConfigMaxRoomUserLimits`**

`IsUserConfigMaxRoomUserLimitsEnabled` and `nUserConfigMaxRoomUserLimits` are two fields of `BOOption`, the breakout room settings struct in the Zoom Windows Meeting SDK. Together they cap how many users a single breakout room holds: the first enables the cap and the second stores the number. In the Zoom plugin's breakout rooms example, kept in Anthropic's knowledge-work-plugins repository, the flag is `true` and the limit is 10.

```cpp
// User limits per room
option.IsUserConfigMaxRoomUserLimitsEnabled = true;
option.nUserConfigMaxRoomUserLimits = 10;
```